**Choosing between client-wide and per-call workspace selection (Claude API PHP SDK)**

An API key that isn't scoped to a single workspace leaves the developer to say which workspace a request uses. Code that also runs the tool runner or the Managed Agents methods can cover them all with a middleware, a function that adjusts outgoing requests, which sets the `anthropic-workspace-id` header across the client. The alternative in the Claude API PHP SDK is repeating an argument on each `create()` call. The two can be combined, and the per-call argument, `workspaceID:`, wins over the middleware's header.